# Reading the response that follows a compaction swap

When the Claude API's compaction feature (beta) summarizes older messages, an application may keep some turns after the compaction block. On models with preserved thinking, such as Claude Fable 5.1, thinking blocks in those kept turns go through a prefix check against the conversation that produced them. The compaction response gives no verdict on that thinking. The evidence arrives one call later, on the first request sent after the swap.

How that evidence looks depends on `thinking.block_binding.prefix_mismatch_behavior`:

```python
thinking = {
    "type": "adaptive",
    "block_binding": {"prefix_mismatch_behavior": "error"},
}
betas = ["compact-2026-09-04", "thinking-binding-controls-2026-08-01"]
```

The second header in that list enables the setting, and it goes out in addition to the compaction header.

| Setting | What comes back | Interpretation |
| --- | --- | --- |
| `"error"` | 200, `input_transformations` empty | No thinking block failed the check, and none was dropped. |
| `"error"` | 400 saying a block is bound to a different conversation | A block failed. The message opens with the path of the first failing block. |
| `"drop_block"` | Success, with entries carrying `reason: "prefix_binding_mismatch"` | Each entry is a dropped thinking block. |

With the 400, the leading path locates the earliest failing block in the request, which is the place to begin investigating. With `"drop_block"`, look at every entry's `path`. One that lands inside a kept turn means a condition for kept thinking didn't hold for that turn, for example because a kept message was edited or `system` changed.

A test benefits from `"error"` because a failed block stops the request outright. Production code can choose `"drop_block"` so that requests still succeed when a condition is broken. On Claude Sonnet 5.5 and Claude Haiku 5.5, either value works only with adaptive thinking.